**Will lifting a Managed Agents budget wake up every paused workflow run?**

*I interrupted one run on purpose earlier and don't want it restarting when I add funds to the session.*

That run won't restart. In Claude Managed Agents (beta), a session that stopped with `budget_reached` resumes once you change its budget to a value above the consumed list cost, or remove the budget. Only the work that the budget paused comes back, and a workflow run that an interrupt paused stays paused.

You can confirm this on the session's event stream. As the work resumes, the session emits one `workflow_run.status_running` event for each workflow run that the budget paused. If the budget paused two runs and an interrupt paused a third, expect two of those events from the resume.